# Case study: a research paper built around a Claude project

A graduate student is writing a research paper that draws on a dozen reference documents. At first she uploads the relevant files to the Claude app each time she has a question, so the same materials go in repeatedly.

She then creates a project and adds all the reference materials to its project knowledge. With the documents in place, she can ask multiple questions about them while using fewer messages than uploading them each time would require.

Caching explains the difference. Documents uploaded to a project are cached for future use. When she refers to that content again while it is still cached, the cached portions count less against her usage limits than new content would. She can work with the same documents repeatedly without using up her messages as quickly.

After setting the paper aside for a long break, she returns to the project. Her first message counts the project content in full, because caches expire after a period of inactivity. This is expected, and it marks the condition on the benefit: the reduced counting applies only while the content is still cached.

Later the reading list grows, and the capacity of the project becomes a concern. Claude projects offer a Retrieval Augmented Generation (RAG) mode that allows for expanded project knowledge capacity. The two features address separate needs: caching lowers how much reused content counts against limits, while RAG mode increases how much knowledge a project can hold.